**Finding the report Windows saved**

Kwame manages PCs for an engineering consultancy. Word crashed on an engineer's Windows workstation while Claude for M365 was editing a document inside the app. The engineer took no screenshot, and Kwame wants a file he can attach to the ticket.

Windows Error Reporting keeps a report for each crash or hang. The reports are in one of two folders, so Kwame checks both.

The folder for the signed-in user:

```text
%LOCALAPPDATA%\Microsoft\Windows\WER\ReportArchive
```

The folder for the whole machine:

```text
C:\ProgramData\Microsoft\Windows\WER\ReportArchive
```

He uses the time that the engineer gave him to pick out the matching report. These files exist on Windows only. In a Claude for M365 investigation they come after Reliability Monitor and Event Viewer.